**Field reference: the Okta federation rule for the Claude API**

Anthropic's half of Workload Identity Federation with Okta has three resources: a federation issuer (the registered Okta server), a service account, and a federation rule that matches Okta tokens and targets the account. Create them with the Admin API, or open `platform.claude.com/keys/workload-identity` in the Claude Console, click **Connect workload** and select **Custom OIDC**. You need permission to create all three resource types in the Claude Console for your Anthropic organization.

Anthropic's example rule:

```json
{
  "name": "okta-pipeline",
  "issuer_id": "fdis_...",
  "match": {
    "subject_prefix": "0oa1b2c3d4e5f6g7h8i9",
    "audience": "https://api.anthropic.com"
  },
  "target": { "type": "service_account", "service_account_id": "svac_..." },
  "workspace_id": "wrkspc_...",
  "oauth_scope": "workspace:developer",
  "token_lifetime_seconds": 600
}
```

- **`issuer_id`** holds an `fdis_...` ID for the federation issuer. When that issuer sets `"jwks": {"type": "discovery"}`, Anthropic obtains Okta's key set (the JWKS) from the `jwks_uri` listed in Okta's `.well-known/openid-configuration` document.
- **`match.subject_prefix`** holds the Okta service app's Client ID. This works because Okta places the Client ID in the `sub` claim of tokens issued to a service app through `client_credentials`.
- **`match.audience`** is `https://api.anthropic.com`. Anthropic validates the token's `aud` against that fixed URL, so set the same value as the audience of the Okta custom authorization server.
- **`target`** has type `service_account` and an `svac_...` ID.
- **`workspace_id`** takes a `wrkspc_...` ID.
- **`oauth_scope`** is `workspace:developer` in the example.
- **`token_lifetime_seconds`** is `600` in the example.

The wizard and the Admin API take the same values.